`engagement_started`, `engagement_ended` and `endChat` belong to the last two steps of the Zoom Virtual Agent lifecycle described by `build-zoom-virtual-agent`, a skill in the partner-built Zoom plugin for Claude (anthropics/knowledge-work-plugins). The first two names are used to handle the conversation lifecycle, alongside UI state. The third ends the chat, and listeners are cleaned up afterward. The skill words these steps as follows:

```
5. Handle conversation lifecycle (`engagement_started`, `engagement_ended`) and UI state.
6. End chat (`endChat`) and clean up listeners.
```